**The agent I copied for Claude Managed Agents has both web tools disabled, yet my task is summarizing release notes that live on public sites. How do I flip them, and should I do so on my other agents too?**

Set `enabled: true` on the named entries in the `configs` array of `agent_toolset_20260401`. In TypeScript, the `tools` entry becomes:

```typescript
{
  type: "agent_toolset_20260401",
  default_config: { enabled: true, permission_policy: { type: "auto" } },
  configs: [
    { name: "web_fetch", enabled: true },
    { name: "web_search", enabled: true },
  ],
}
```

Your summarizing job qualifies because, as described, it needs the web. That is the only test, so apply it agent by agent. General-purpose or open-ended agents keep `web_fetch` and `web_search` off. The `auto` policy can pause a call for approval: answer `deny` in unattended runs, and never `allow` everything.